**Q: Which compute-heavy AI tasks are worth paying for?**

The 2026 State of AI Agents Report names three: complex code generation, multi-step research synthesis and detailed document analysis. According to the report, all three require more compute but deliver outsized returns, with the condition that they are done well. The report gives these examples while discussing a finding from Anthropic's 2025 Economic Index, that the most expensive tasks had the highest usage rates. They illustrate its argument that capability matters more than cost when businesses decide where to deploy AI, and that return on investment should be judged by business outcomes.